**Suppose orchestration mode is on and my user just says "thanks" or asks to fix one typo. Is the agent supposed to spin up a whole workflow for that too?**

No. In Anthropic's orchestration mode example for the Claude API, the description of `Workflow` (the tool that runs subtasks as parallel agents) has a standing consent section. While a system message confirms that the mode is on, it tells the model to author and run a workflow for every substantive task by default, and to lean toward verifying findings adversarially. It carves out two solo cases: conversational turns and trivial mechanical edits. When a system message says the mode is off, the normal opt-in rule returns, and the user must explicitly request a workflow. The switch uses mid-conversation system messages, so confirm model and platform support, and expect fan-out to multiply token usage.